**`mcp-publisher --help`**

`mcp-publisher --help` checks that `mcp-publisher`, the official CLI for publishing Model Context Protocol (MCP) servers to the MCP Registry (in preview), is correctly installed.

```bash
mcp-publisher --help
```

A working installation prints the heading "MCP Registry Publisher Tool", the usage line `mcp-publisher <command> [arguments]`, and the list of commands. The output ends by pointing to `mcp-publisher <command> --help`, which gives more information about one command.